An embedded developer's device runs a message broker that lets guests connect with no password. She reasons that the handlers behind the guest login sit past the login step and need less scrutiny. The Early Reachability Audit in the Claude Security plugin for Claude Code classifies them differently.

The audit places the authentication boundary at the code point where a peer's identity is established, such as the first successful credential check, key verification or session validation. A mechanism satisfiable without a secret does not cross that boundary, and the audit names anonymous, null and "none" authentication as examples. Code behind only such a mechanism is pre-authentication. Her guest-accessible handlers therefore count as pre-authentication paths, and those that are sensitive or complex enter the audit's ranked inventory as early against the authentication boundary.